`option.WithoutOpenTelemetry()` turns OpenTelemetry off for a single client in the Anthropic Go SDK. The option takes no arguments and is passed to `anthropic.NewClient` when that client is created. Because the setting belongs to one client, a program can hold a quiet client beside another that is configured for tracing.

```go
quietClient := anthropic.NewClient(option.WithoutOpenTelemetry())
```